Reducing alert noise on a managed device fleet involves three steps as one Claude marketplace listing describes it: look over what is firing, find the pattern, and acknowledge alerts in bulk. A tool named `acknowledge_alerts` appears among that listing's tools. The listing belongs to the LogMeIn Resolve connector, which brings the Resolve remote monitoring and management platform into Claude.